**Constructing `BetaManagedAgentsAutoPolicy` in each typed SDK**

`BetaManagedAgentsAutoPolicy` is the class for the Claude Managed Agents `auto` policy, in which the server evaluates each tool call. Java, PHP and C# share the name. Go fills the `OfAuto` arm of the `PermissionPolicy` union with a `Param` type.

```java
// Java 2.63.0+
.permissionPolicy(BetaManagedAgentsAutoPolicy.builder().build())
```

```php
// PHP 0.48.0+
permissionPolicy: BetaManagedAgentsAutoPolicy::with()
```

```csharp
// C# 12.48.0+
PermissionPolicy = new BetaManagedAgentsAutoPolicy()
```

```go
// Go 1.72.0+
OfAuto: &anthropic.BetaManagedAgentsAutoPolicyParam{}
```